# Questions and answers: Claude Code input errors that changed between versions

**What does `Claude Code can't read the keyboard here` mean?**
It means that `claude` ran without `-p`, so it tried to start an interactive session, yet its standard input wasn't a terminal. A pipe, a redirect, or the launching program's own input stream took the terminal's place, and an interactive session needs a terminal from which to read keystrokes.

**An older installation shows a blank screen or `Raw mode is not supported` in that situation. Is that related?**
Yes. Before v2.1.287, Claude Code didn't print the keyboard message. It started the interface anyway and then either displayed nothing or failed with an error containing `Raw mode is not supported`. Seeing `Raw mode is not supported` during `claude install` is a separate case with its own troubleshooting.

**Why did a whitespace-only prompt once produce a 400 error?**
Before v2.1.229, Claude Code forwarded a message made only of whitespace to the API, which rejected the request with a 400. Claude Code now refuses such a prompt in non-interactive mode and doesn't send it.

**Does a blank message end an Agent SDK session?**
No. When a whitespace-only message reaches a running Agent SDK session, or a session started with `--input-format stream-json`, Claude Code closes that turn without calling the model, and the session can still be used. The program receives the refusal as an informational message, and the turn's result text is:

```text
Blank prompt — the message was only whitespace, so nothing was sent to the model.
```

A program that reads the result text should recognize this string as a refusal from Claude Code, since no model produced it, and send another message that contains visible text.